**Four operator mistakes with workflow runs, corrected**

These corrections apply to dynamic workflows (beta) in self-hosted Claude Managed Agents, where the server runs an agent-written script, called a workflow run, that starts many agents.

**Ending a run in order to pause it.** An ended run can't be resumed. List the open runs first with `cma-server sched -config /etc/cma-server/config.yaml runs`, and check the session ID and run ID before ending anything.

**Using `--all` for a single run.** In place of `runs`, `end-run <session-id> --all` ends every run of the session. To end only one, pass both IDs, as in this Kubernetes command with the placeholders filled in:

```bash
kubectl -n cma-server exec deployment/cma-server -- /usr/local/bin/cma-server sched -config /etc/cma-server/config.yaml end-run <session-id> <run-id>
```

A server values file that sets `earlierNames: true` calls for the earlier object names in that command.

**Copying the Kubernetes path to Docker Compose.** The path `/usr/local/bin/cma-server` belongs to Kubernetes. On Docker Compose, the binary is `/opt/cma-server/bin/linux_amd64/cma-server` for `x86_64` and `/opt/cma-server/bin/linux_arm64/cma-server` for `aarch64`. Reach it with `docker compose exec cma-server sh -ec`, run from the directory that holds `docker-compose.yml`.

**Confusing the two concurrency settings.** Both limit how many agents work at once, and lowering them reduces how far spending overruns a session budget. They differ in scope. `workflows.max_live_threads_per_run` governs each new run, while `workflows.max_live_threads` governs all of a session's runs together. Lower them in the settings file and apply the change. For a run that is already open and has to stop now, use `end-run`.